Suppose turn 2 of a Claude API conversation skips opting in to cache diagnostics, and turn 3 then asks for a comparison with turn 2. No fingerprint, the stored record used for comparison, exists for that turn, because the API keeps one only for opted-in requests. Avoiding such gaps means opting in on each turn rather than once. The opt-in is the `diagnostics` object included in the request.